**What's the right exit condition for a tool loop in Go? Mine currently stops whenever it finds no tool blocks.**

Base the decision on the stop reason first. In a manual loop with the Claude Go SDK (`github.com/anthropics/anthropic-sdk-go/v2`), run tools only when `resp.StopReason` equals `anthropic.StopReasonToolUse`. Any other stop can cut a tool call off, so the presence of a tool call block doesn't prove that the call is complete. Handle `pause_turn` earlier, because it signals that a server-side tool hit its iteration limit and the request should be re-sent. Every remaining stop reason ends the loop.

```go
if resp.StopReason == anthropic.StopReasonPauseTurn {
    continue // re-send; cap consecutive resumes, e.g. at 5
}
if resp.StopReason != anthropic.StopReasonToolUse {
    break
}
// safe to execute tool calls from here
```